Sofia's pull request had her manager's sign-off in the morning. After lunch an agent pushed a fix, and now an approvals check on GitHub is asking for sign-off again. She wants to understand why, and whether the agent will clear that check for her.

The check is Claude Approvals and the agent is PR Steward. Both are Claude Ship agents, and PR Steward is in public beta on Team and Enterprise plans. What PR Steward does depends on what the check is waiting for. Where the Claude Approvals check waits for something that a commit can fix, such as open Code Review findings, PR Steward works on that. Where the check waits for people's approvals, PR Steward leaves it.

After PR Steward pushes, the check can ask for approvals again, which is what Sofia sees. She needs to go back to her manager for a fresh approval.